**Every few hundred sessions, one Claude conversation gets stuck: a 400 about thinking blocks, our code drops the blocks and retries, it works, and the next message fails identically. Why won't it heal?**

Your recovery changes the outgoing request but not the stored history. With preserved thinking on the Claude API, each replayed `thinking` block is checked against the conversation that came before it, and the API refused yours. The retry omitted those blocks, then the following turn rebuilt the request from storage and sent them again. That cycle repeats on every turn for the rest of the conversation.

A strip only works when it is deterministic and recorded: the same blocks are removed by a fixed rule, and the removal is saved with the conversation so that later requests leave them out too.